The value `efs-2026-10-01` goes out in the `anthropic-beta` header at all times for External Storage managed by the Anthropic Terraform provider. Extra header values come from the provider's `betas` and from a list on the resource, which can be edited by itself without replacing the storage. Should the API stop accepting a listed value, the fix is to correct the list and then apply without a refresh:

```
terraform apply -refresh=false
```

That per-resource list is the optional `betas` argument of `anthropic_beta_external_storage`.